**Am I right that with canva-creator my social posts end up staged in HubSpot, but I paste the emails into my email tool myself?**

Yes, that matches the example workflow in the gotchas file of the canva-creator skill, part of Anthropic's small-business plugin. For a calendar with six social rows and two email rows, Claude drafts six social captions and then stages six social posts in HubSpot. The two emails take a separate route. Claude writes each one in full as plain text, with a subject, a preheader and a body, and shows them inline in the conversation for the owner to copy into their email tool. No Canva design is produced for those emails, because the skill keeps emails text-only.